Building something nobody wanted accounted for the failure of 42% of startups, and that figure predates the era of agentic coding. Tools such as Claude Code have since drastically shortened the path from having an idea to having a product, which leads Anthropic to predict that the rate is going to rise. Both the cited number and the prediction appear in the Idea stage chapter of Anthropic's Founder's Playbook, a guide to building an AI-native startup.